# How to change an agent's tools partway through a Claude conversation

A support agent might begin with lookup tools and gain refund tools later. Mid-conversation tool changes, a beta, allow that.

**Confirm the model.** Eligible models are Claude Opus 5.6, Opus 5.5, Opus 5, Opus 4.8, Fable 5.2, Fable 5.1, Fable 5, Mythos 5.2, Mythos 5.1, Mythos 5, Sonnet 5.6, Sonnet 5.5 and Haiku 5.5. Claude Sonnet 5 is excluded. Mid-conversation system messages and `clear_at` messages use this same list.

**Choose a beta.**

- `mid-conversation-tool-changes-2026-07-01` handles changes by reference.
- `inline-tools-2026-09-15` handles changes by value or by reference, on the Claude API, Claude Platform on AWS, Claude Models on Google Cloud (Anthropic managed) and Microsoft Foundry. Vertex AI and Amazon Bedrock are not on that list.

**Check the Bedrock route.** Tool changes are in beta on the Claude API, Claude Platform on AWS, Bedrock, Vertex AI and Foundry, but the docs rule out Bedrock's InvokeModel API. They also list neither Claude Fable 5.2 nor Claude Mythos 5.2 on Bedrock for this feature.

**Add instructions alongside the new tools.** A mid-conversation system message can explain the refund policy. These messages are generally available on the same five platforms. On Bedrock, Converse accepts none, and InvokeModel skips ARN-versioned models and older Mythos models.

**Limit an instruction's scope if needed.** A turn-scoped system message uses `clear_at` and needs beta `mid-conversation-system-clear-at-2026-08-21`. It is in beta on those five platforms too, and Bedrock and Vertex AI take that value as a beta.